Having read that his receivables are in bad shape, a print shop owner wonders what to do next. The business-pulse skill in Anthropic's small-business plugin closes each run with one line on what the pulse covered, then the single most relevant next step and at most two others nearby. If cash or accounts receivable (AR) flagged red, as in his case, it suggests saying "who owes me money," which runs `invoice-chase`. If growth questions dominate, "is my marketing working" runs `growth-pulse`. To make the pulse recurring, "Monday brief" runs `/monday-brief` every week. The limit is three offers, and Claude never repeats an offer that the owner declined during that session.